An IT manager at a food packaging plant is handed a write-up on connecting the plant's SAP system and wants to know which statements were really tested. The custom-connector skill in the Claude for Manufacturing plugin is written with that reader in mind. It tells Claude to report each rung of its access ladder, in the connection plan, by the call that actually checked it. "I searched the public MCP registry for SAP and found nothing official" is acceptable only if a registry search ran. Claude is told never to write "I checked your connector directory" or "three connectors are installed on this account" unless the account's own connector listing was queried in that run. The tools that happen to be loaded in the session are not that listing. Any rung Claude could not check appears as not checked, with the reason.